**`"tags": {}` on a chat from the Compliance API list. So it's untagged?**

Not necessarily. In the response of `GET /v1/compliance/apps/chats`, `tags` maps each tag key's text to its value's text, and it covers only the tags set on the chat itself. A project's tags aren't included.

The map comes back empty in four cases:

- The chat has no tags.
- The chat's `deleted_at` timestamp is set.
- The chat is currently in a project.
- The chat's tags aren't served.

Only the first case means the chat is untagged. Looking at `deleted_at` and `project_id` on the same object helps with the second and third cases, but an empty map alone doesn't prove that a chat has no tags.